# Briefing: Time and Trustworthiness in the `/explore-data` Skill

**Subject.** `/explore-data` is a dataset profiling skill in the data analyst plugin that Anthropic publishes in its knowledge-work-plugins GitHub repository. Time matters in several parts of the guidance it gives Claude.

**Context.** The skill's Quality Assessment Framework is divided into a completeness score, consistency checks, accuracy indicators and a timeliness assessment. The last two bear on whether a table's dates and values can be trusted.

**Timeliness.** Claude is to establish the table's last update, its expected update frequency, any lag between the time an event happened and the time it was loaded, and any gaps in the time series.

**Accuracy.** Two of the five red flags involve time. Stale data shows up when `updated_at` has no recent changes although the system is active. Impossible values include dates in the far future and negative durations, along with ages > 150. The other three flags concern the values themselves. Placeholders include 0, -1, 999999, "N/A", "TBD", "test" and "xxx". Default values reveal themselves through a suspiciously high frequency of a single value. Round number bias, in which all values end in 0 or 5, suggests that figures were estimated and not measured.

**Temporal patterns.** Separately from quality, the skill lists six things to look for in time series data. A trend is sustained movement up or down, and seasonality is a pattern repeating weekly, monthly, quarterly or annually. Day-of-week effects are differences between weekdays and weekends, while holiday effects are drops or spikes around known holidays. Change points are sudden shifts in level or trend, and anomalies are individual data points that break the pattern.